Hamid sells commercial solar installations and has just taken on a second salesperson. He needs to hand some opportunities to her, record what was said on recent calls, and rearrange the steps that a sale moves through.

For sales records kept in ActiveCampaign, the ActiveCampaign plugin for Claude provides `deals-crm`. It manages the sales CRM (customer relationship management system) in ActiveCampaign, which covers deals, pipelines, stages, deal notes, owner assignment and custom objects. A pipeline is the sequence of stages that a deal passes through. The listed uses of `deals-crm` include creating or updating deals and building or reorganizing a pipeline.

Handing opportunities to the new hire is owner assignment, the call records are deal notes, and rearranging the sales steps means reorganizing the pipeline and its stages.